**A text block in my Claude Compliance API local session transcript is one short line, yet `truncated` is true. How can something so short be truncated?**

On `text` blocks from the local session messages endpoint, `truncated` covers more than length. It is true in four cases:

- The text was shortened by the server's fixed per-string bound, approximately 1 MiB.
- Ancillary content that the block carried, such as citations, was omitted.
- The block stands in for a non-text block whose content is not shown.
- The block is an explanatory marker that the server inserted, with its text in square brackets, for example one prefacing client-asserted history (assistant content the client supplied).

A short block fits one of the last three. For the first case, no request parameter raises the per-string bound.